**Skills that use the drill-me or explain-to-me setting**

Drill-me and explain-to-me are the two learning styles offered in `/law-student:cold-start-interview`, the setup skill of Anthropic's claude-for-legal law-student plugin. Drill-me pushes back without giving the answer, while explain-to-me scaffolds first and then tests. The student's choice feeds three skills:

- `/law-student:socratic-drill`
- `/law-student:irac-practice`
- `/law-student:cold-call-prep`

The choice is a default that the student can override per session.